Two pharmacy-counter tablets share one login, and the inventory helper running on them saves chat history under that login name. Staff on one tablet sometimes continue a chat that includes reasoning produced on the other. The helper runs on Claude Opus 5.5 through the Claude API, a model with preserved thinking. On such models, each `thinking` block's `signature` records the conversation that produced it: the top-level `system` prompt, the set of `tools`, and every earlier message. A block replayed under a different conversation does not match that record, so the reasoning is dropped (`drop_block`) or the request fails (`error`).

The audit question is whether a thinking block from one conversation can ever be sent under another. Shared session keys, as on these tablets, and multiplexed users are the typical causes. The developer reads how histories are keyed and confirms that each key maps to a single conversation.